An agent keeps only its most recent turns, and a slow crawl that began much earlier finally delivers its result. The `tool_use` block for that async call has been trimmed away, as can also happen when messages before a `compaction` block are dropped. The application has two options in the Claude Messages API: put back the call along with its results from a saved copy, or, lacking a copy, drop all results of the call. Until it does one of these, the request fails with the 400 error ``unexpected `tool_use_id` found in `tool_result` blocks``.